Sign Out User, in the Claude platform's beta organization Users API, reaches beyond the organization that calls it. It ends the member's sign-in sessions and removes their trusted devices wherever they use Claude, and that scope includes other organizations and individual plans. The member is not removed from the organization.

```
POST /v1/organizations/users/{user_id}/sign_out
```